Rhizome AI, a health authority research plugin in the Claude Marketplace, names seven further authorities under "More" in its list of databases for Enterprise accounts. They are Argentina ANMAT, India CDSCO, South Africa SAHPRA, Saudi SFDA, Türkiye TİTCK, Israel MoH and UAE EDE. The listing places them within the 50+ additional databases that it says are all translated to English.